**Worked example: answering a query with `VectorIndex`**

This example comes from the Python retrieval-augmented generation (RAG) implementation in the Claude Academy course "Claude with Google Cloud's Vertex AI". A report has already been split into sections, and each section's embedding (a numerical vector that represents its meaning) sits with its text in `store`, an instance of the course's custom `VectorIndex` class. A user now asks what the software engineering department did last year.

The question starts as a string, while the store compares vectors. The query must enter the same embedding space as the stored sections, so it goes through `generate_embedding`, the function that was used on the chunks:

```python
user_embedding = generate_embedding("What did the software engineering dept do last year?")
```

Next comes the search. The vector database takes the question's vector and looks for the stored vectors nearest to it in high-dimensional space. The second argument, `2`, asks for the two most similar chunks:

```python
results = store.search(user_embedding, 2)

for doc, distance in results:
    print(distance, "\n", doc["content"][0:200], "\n")
```

Every result unpacks into a document and its cosine distance score. The loop prints the score, followed by the first 200 characters of the chunk's text.

Two sections come back:

| Section | Cosine distance |
|---|---|
| Section 2: Software Engineering - Project Phoenix Stability Enhancements | 0.71 |
| Methodology | 0.72 |

A lower distance means that the content is more similar to the query. The Software Engineering section, at 0.71, is the closer match by a small margin. Both sections are relevant to the question about what the department accomplished.